# Look-alike messages in the Verification Portal

The Verification Portal is Anthropic's site for applying to programs. A company that uses Claude in a vendor's product and applies there from the vendor's link, for the data retention exemption or Enterprise Frontier Safeguards (EFS, in beta), can meet two pairs of messages with similar wording and different meanings.

## Two ways to be told "not eligible"

The first appears right after submission. A successful submission displays **In review**. When a message says instead that the organization isn't eligible yet, nothing was sent to Anthropic, so there is no decision to wait for.

The second is the status **Not eligible yet** on the application's page. It reports either that Anthropic did not approve the application or that an approval has ended. Check whether the page names a time for reapplying. If so, wait for it and click **Apply again**; if not, click **Contact support**.

## Two ways to be told "approved"

The accompanying button separates these outcomes.

| Status | Button | Meaning |
| --- | --- | --- |
| **Approved** | **Finish setup** | The company proceeds to setup, where it gets the exemption or turns on EFS. |
| **You're approved** | **Set up organizations** | The EFS terms aren't open to the company. |

In the second row, EFS requires clicking **Contact support**. The data retention exemption remains obtainable where Legacy zero data retention (Legacy ZDR) applies. Under it, Covered Models, which otherwise require data retention, run under the vendor's Legacy ZDR, provided the vendor has it and has finished its own steps with Anthropic. Through a vendor, either approval covers only the company's internal use.